An esports league already has a bracket-commentary bot calling Claude through Okta, and a highlight-caption tool is next. To save effort, the developer considers loosening the existing access rule until both programs fit under it.

A second rule is the recommended path. In Workload Identity Federation (WIF) on the Claude API, a federation rule sets which Okta tokens can be exchanged for an Anthropic access token, and each Okta service app should have a separate rule rather than share one with other apps. Every rule's `match` block should be locked to the narrowest scope that fits the use case. The league would therefore keep the commentary bot's rule, with `subject_prefix` set to that app's full Client ID, and create another rule for the caption tool's Client ID. Neither value takes a trailing `*`, and both rules also pin `audience`.